**Testers describe our onboarding bot on Claude Opus 4.8 as blunt. It skips the reassurance and barely uses emoji. Can we soften it?**

What they noticed is the baseline voice. Claude Opus 4.8 tends to write in a direct, opinionated style, keeps validation-forward phrasing (opening by affirming the user) to a minimum, and uses emoji sparingly.

If your product's voice is warmer or more conversational, ask for that in the prompt:

```text
Use a warm, collaborative tone. Acknowledge the user's framing before answering.
```

The first sentence sets the overall tone. The second tells Claude Opus 4.8 to recognize how the user put the question before it moves on to the answer.